Someone who has not been assigned to the Claude application in Microsoft Entra ID, either individually or through a group, will not be provisioned and cannot sign in to Claude with single sign-on (SSO). Finishing the SAML configuration does not by itself grant access. To let a person or a group in, an admin opens the Claude application in Entra and makes the assignment under **Users and groups**.